**Q: I'm new to the Zoom Meeting SDK on Windows. I have helper functions for captions, but where do they all get called once I'm in a meeting?**

The integration example in the Zoom plugin's Windows Meeting SDK captions guide uses two handlers. `onInMeeting` receives the `IMeetingService*`, initializes the caption controller, checks which transcription features are available and starts live transcription with translation. A second handler, `onIsHost`, is for the host: it enables manual captions and assigns the caption privilege to the host itself. The functions they call are the guide's own helpers, and in `assignCaptionPrivilege` a user ID of 0 means the current user.

```cpp
void onInMeeting(IMeetingService* meetingService) {
    initializeCaptions(meetingService);
    
    // Check available features
    checkTranscriptionFeatures();
    
    // Start live transcription with translation
    startLiveTranscription();
}

// For host: enable manual captions
void onIsHost() {
    enableManualCaptions();
    assignCaptionPrivilege(0, true);  // Assign to self
}
```